After months of use, the stored notes behind a property manager's maintenance assistant have become cluttered. The developer who runs it would like a tidier version that draws on the sessions already held.

The Claude API beta has a job for this, called a dream. A dream uses past sessions to produce a reorganized version of a memory store, the container that holds memories. He starts one with Create a Dream:

```
POST /v1/dreams
```

The job is asynchronous, which means the request starts the work and comes back without waiting for it to finish. What he receives is the dream itself, and he polls it for the result by checking it again later:

```
GET /v1/dreams/{dream_id}
```

His script should therefore treat the POST response as the thing to poll and look for the reorganized memory store afterward.